**Payment pages, recurring billing and integration code with Claude**

Setting up payment pages, handling recurring billing and generating integration code are tasks that come up when building on the GoCardless payment API, as is following best practices for error handling and security. Claude users can get help with each of these from one marketplace listing on claude.com, which names them as its uses: the GoCardless plugin.